Sign-in connections are what refresh tokens are attached to in Sign in with Claude, a beta service whose behavior can change. A refresh token is the value that an app with **Offline access** and the `offline_access` scope receives so that it can get a new ID token without returning the user to Claude. Each such token belongs to a sign-in connection. Two parties can end the connection: you, as the app's developer, and the user.